The `managed-agent-cookbooks/earnings-reviewer` directory in Anthropic's `anthropics/financial-services` repository is the Managed Agent cookbook for `POST /v1/agents`. It holds the Claude Managed Agent version of Earnings Reviewer, the agent that turns an earnings call and filings into a model update and a note draft. This version has the same source as the `earnings-reviewer` Cowork plugin: the directory is a deploy manifest that references the plugin's canonical system prompt and skills.